Entries in the Activity Feed, part of Anthropic's Compliance API, describe resource events: authentication, chat creation, file uploads, project changes, administrative actions, and similar. Each tells who acted, what they did, and when. Prompt text and model responses inside chats or messages are absent from the feed. Message bodies and file contents come from the chat, message, and file endpoints, which serve Claude Enterprise content and require a Compliance Access Key (created in claude.ai) with the `read:compliance_user_data` scope.